When a shipping fee is either an amount or a phrase like "free", no single type fits the field. The schema for Claude's structured outputs (responses constrained to a JSON schema) handles such a case with the keyword `anyOf`. Ruby code does not need to spell out that keyword by hand:

```ruby
class Shipping < Anthropic::BaseModel
  required :fee, Anthropic::UnionOf[Float, String]
end
```

Typing the field as `Anthropic::UnionOf[T1, T2]` is how the Claude Ruby SDK produces the `anyOf`.